Halfway through writing a deploy job for a coffee roaster's roast-profile plugin, Tomas adds a prompt that asks a human which version to go live with after the very first upload. The prompt isn't needed.

In the Plugins API for Claude Enterprise organizations, creating a plugin with `POST /v1/organizations/plugins` makes the first build the served version, meaning the one that members are given. The response's `latest_version_id` holds that version's ID. Tomas's job should store it as the version it wants served, because the next setup steps use it: checking that version's content scan and then pinning the plugin to it. Being served doesn't make the plugin available, though. A plugin created through this API inherits its marketplace's default installation setting, which is `not_available` unless someone has set one.